The file operations in Task 5 of the initiating-coverage skill (Anthropic's anthropics/financial-services repository) replace manual copy and paste with tools. Claude uses the Read tool for the Task 1 research and Task 3 valuation .md files. It uses the XLSX skill for the financial model .xlsx, which is the Task 2 workbook with Task 3's tabs. The DOCX skill inserts the Task 4 .png charts and saves the output:

```
[Company]_Initiation_Report_[Date].docx
```

The skill's stated reason is that this approach is efficient, reproducible and keeps data flowing correctly from source files to the final report.